**I've got two related points that I normally fold under a single heading. If I use brief-section-drafter from claude-for-legal, it'll be fine keeping two arguments together in one section, right?**

No, that runs against its guidance. The `brief-section-drafter` skill in the litigation-legal plugin of Anthropic's claude-for-legal repository calls for a single argument in each section of a brief. Its wording is: "One argument per section. If it's really two arguments, it's two sections."

The test is whether your two points are really separate arguments. If what looks like one argument turns out to be two, the skill tells Claude to split the material so that each argument has its own section. The result is still a first draft, which a partner is expected to edit.